**I'm hooking a Discord bot up to Claude Code. Who out there can actually send it a direct message?**

That depends on which servers the bot is installed in. The Discord plugin, found at `external_plugins/discord` in Anthropic's `claude-plugins-official` GitHub repository, connects a Discord bot to Claude Code through an MCP server that forwards incoming messages to Claude. Discord itself permits DMs only between accounts that share a server. If your bot lives in one private server, only the members of that server can reach it. If you add it to a public community, every member of that community can open a DM with it. DMs that get through are then handled by the plugin's DM policy, which defaults to `pairing`.